**Need numbers for a migration proposal: Claude Fable 5.1 to Claude Fable 5.2. What has been measured on large-scale defect hunting?**

Anthropic's internal defect-search benchmark, which tests work larger than one context window, ran both models alone. Claude Fable 5.2 scored higher and cost less than Claude Fable 5.1 at each effort level:

| Effort | Score gain for Fable 5.2 | Cost versus Fable 5.1 |
| --- | --- | --- |
| `low` | 3.6 points | 32% less |
| `medium` | 3.8 points | 37% less |
| `high` | 6.1 points | 21% less |

The biggest score gain came at `high` and the biggest saving at `medium`. These figures use list prices at the time of measurement on one benchmark, so back the proposal with a test on your own tasks.